`instructions` is an optional field on a `memory_store` resource of a Claude Managed Agents deployment (beta API). It carries per-attachment guidance telling the agent how to use that particular store. The text is rendered into the memory section of the system prompt and may be at most 4096 characters long.

```json
{
  "type": "memory_store",
  "memory_store_id": "memstore_abc123",
  "instructions": "Check this store for notes from earlier reports before writing a new one."
}
```